Three different failures can interrupt a museum guide app's long visitor chats, and its developer would rather not maintain three recovery routines. He looks for one move that gets any stuck conversation going again.

With message threads, the Claude Messages API beta (header `message-threads-2026-08-12`) that stores a conversation briefly on the server, that move is a replay. The app sends the full conversation from its own copy, with `system` and `tools`, in a new create request:

```json
"thread": {"type": "create"}
```

Replay plays a different role for each error. For the 404 `thread_not_found`, it is the fix. For the 400 `thread_already_continued`, the first choice is to continue from the latest response `id`, and replay covers the case where the app never received it. For the 400 `thread_continue_in_flight`, replay is the alternative to waiting for the other request and continuing from its `id`.